**Q: Our organization doesn't have External Storage enabled, so I assume `inference_data_privacy` on `anthropic_beta_workspace` will have nothing in it. Correct?**

Not quite. In the Anthropic Terraform provider's `anthropic_beta_workspace` data source, `inference_data_privacy` includes `safeguards_storage` even if your organization doesn't have External Storage enabled. That nested attribute says where the data that Anthropic's safeguards systems retain for the Workspace goes. The other nested attributes, `human_review` and `transcripts_storage`, behave differently: each has a value only if the corresponding feature is enabled. All of this assumes `efs-2026-10-01` is in `betas`, because Terraform reads `inference_data_privacy` only under that condition.